**Get Eligibility List: the 200 response**

Get Eligibility List, the beta Claude API endpoint that only Anthropic-approved platforms can call, answers a successful request with status 200 and a `BetaEligibilityList` object describing one eligibility list version. The example response carries five fields: `id`, `created_at`, `file`, `policy` and `type`.

```json
{
  "id": "elst_011CZkZEw1jJdr7oATSiWoB2",
  "created_at": "2026-11-20T17:00:00Z",
  "file": {
    "sha256": "9f86d081884c7d659a2feaa0c55ad015a3bf4f1b2b0b822cd15d6c15b0f00a08",
    "size_bytes": 5641440
  },
  "policy": "efs_edc_20261119",
  "type": "eligibility_list"
}
```